**`backgroundTasks()` return value: what do `true` and `false` mean, and can it reject?**

In the TypeScript Agent SDK (v0.2.139 or later), this `Query` method moves running Bash commands and subagents to the background. When background tasks are enabled for the session, the promise resolves to a boolean:

* `true`: a task was backgrounded, or you omitted `toolUseId`.
* `false`: the `toolUseId` you passed matched no foreground task.

Omitting the argument is enough to get `true`, so the value is most informative when you target one tool call.

It can reject. If background tasks are disabled for the session, such as with `CLAUDE_CODE_DISABLE_BACKGROUND_TASKS`, the promise rejects and nothing is backgrounded. Code that might run in such a session should handle the rejection as well as `false`.